**Q: I resent the exact same body with my `fallback_credit_token` and got a 400 saying it must be redeemed by continuing the partial response. Nothing changed in the request. What gives?**

Some tokens can't be redeemed with an exact-body retry. In the beta Claude Messages API, a `fallback_credit_token` minted in the middle of a server-tool loop, whose partial content was continuable, may only be redeemed with the appended-assistant form. Retry that way: keep the original request body and add one `assistant` message holding the partial text (strip trailing whitespace from the final text block) and the paired server-tool blocks streamed before the refusal. The usual conditions still hold, including redemption within 5 minutes of the refusal.